# Survey Builder: Jotform's plugin for Claude

Survey Builder is a Claude plugin made by Jotform Inc. and listed in the Claude marketplace. According to its listing, the plugin lets a user create, edit and share Jotform surveys, manage the collection of responses, and explore permitted replies.

## Connection

The plugin connects to `mcp.jotform.com`. A user connects a Jotform account and can then work with the forms which that user can access. Two limits therefore appear in the plugin's description: the forms are those the user has access to, and the replies that can be explored are the permitted ones.

## Developer tier

The marketplace shows a developer tier for Survey Builder, and that tier is "Verified." The label has a specific meaning: Verified plugins come from developers whose identity Anthropic has verified. The developer named for Survey Builder is Jotform Inc.

## Contents

Alongside the connection to `mcp.jotform.com`, the plugin includes six named components:

- `create-survey`
- `edit-survey`
- `find-surveys`
- `share-survey`
- `show-survey`
- `survey-results`

Five of the names begin with a verb that marks an action on surveys: create, edit, find, share and show. The sixth, `survey-results`, is named for what it examines. Only `find-surveys` uses the plural "surveys" in its name.